**Q: Claude's Personal Finance numbers don't match my banking app. Why?**

Several things can cause a mismatch in Personal Finance (beta, US only, on Pro, Max, and Ultra plans). Balances can be a day or two old. An account that you linked through two logins may be counted twice. And during any period when Claude can't read one of your banks, the spending figures on the page omit that bank, which can make a budget show more money remaining than you really have. On top of that, Claude is AI and can make mistakes. Check any figure that matters against the bank's own app or your statements.